Time, input size and store count are three limits that a dream can run into. A dream is the research-preview job in Claude Managed Agents that reorganizes a memory store from past sessions. A pipeline that goes over its runtime budget reports `timeout`. An input store bigger than the pipeline's size limit reports `input_memory_store_too_large`. An organization that reaches its cap on memory stores during the provisioning of working storage sees `memory_store_org_limit_exceeded`. A pipeline failure with no classification is `internal_error`. These values appear in `error.type`, whose documented list is not exhaustive.